While wiring up a company-wide assistant for product and operations staff, a developer has the persona, the house rules and the employee's question glued into one block of text. He is unsure which piece should go where.

Anthropic's enterprise chatbot example for keeping Claude in character offers a layout. The system prompt holds the role: Claude is AcmeBot, with listed duties and a professional, concise tone. The user turn carries the end user's query wrapped in XML tags, then rules for interaction, then guidelines for specific scenarios. Shortened, the user turn looks like this:

```text
Here is the user query for you to respond to:
<user_query>
{{USER_QUERY}}
</user_query>

Your rules for interaction are:
    - If unsure, ask for clarification before proceeding

As AcmeBot, you should handle situations along these guidelines:
    - If unclear on a doc: "To ensure accuracy, please clarify section 3.2..."
```

`{{USER_QUERY}}` is the placeholder for the employee's question.